When a stored role ID such as `rbac_role_01CdEfGhIjKlMnOpQrStUv` needs to be turned back into a role name, fetch that one Claude Enterprise custom role from the Admin API by its ID. With a key that has `read:members`, the Python SDK code is:

```python
client = anthropic.Anthropic()

role = client.beta.organization.rbac_roles.retrieve("rbac_role_01CdEfGhIjKlMnOpQrStUv")
print(role.display_name)
```

Over HTTP, the same lookup is `GET /v1/organizations/rbac_roles/{rbac_role_id}`. Claude Console organizations cannot call it, because custom roles are a Claude Enterprise feature of the API.